**Q: Is topping up Claude API credits done somewhere different from changing the card on file? I keep clicking around the Claude Console looking for two separate screens.**

One page handles both. Open the Billing page in the Claude Console at `platform.claude.com/spending/billing`. There you can purchase credits for the Claude API, and you can also manage the payment methods on your account. For a purchase, the minimum amount is $5 USD. Standard accounts can pay with major credit cards, and all payments are in USD. Enterprise customers have a further option, since they can arrange invoicing and other payment methods with Anthropic.